A developer runs a travel-planning agent on Claude Opus 5.6. Halfway through a three-city itinerary, the traveler asks for two more cities, and the token allowance set at the start no longer covers the work.

That allowance is a task budget, a beta Messages API feature (header `task-budgets-2026-03-13`) that gives Claude an advisory token total for a full agentic loop. It can be changed partway through a task. On the next request, send a new `task_budget` in the top-level `output_config`:

```python
output_config = {
    "task_budget": {"type": "tokens", "total": 128000},
}
```

The change affects prompt caching, which reuses repeated prompt prefixes to cut cost and latency. The budget is part of the rendered prompt, so the new value doesn't match cache entries created under the old one. The developer should expect that mismatch when the larger budget is sent.